No single cache-read price applies to all Claude models; each model's rate is its own fraction of base input, listed on Anthropic's Pricing page. An estimate of caching savings looks up the rate for the specific model and applies it only to input that could form a stable, shared prefix. Reading the code shows which input qualifies. The measured quantity that this code profile is blended with is `uncached_input_tokens`, and the repriced result is the caching ceiling.